Dmitri keeps a local copy of the documents his translation agency's agent has saved. To find out which ones were edited, his sync script downloads all of the text each hour and compares it line by line.

A lighter check is available through List Memories, the beta Claude API endpoint that lists the memories (text documents) in a memory store. Every memory always has `content_size_bytes` and `content_sha256` set, including under the default `view=basic`, which makes `content` `null`. A change can therefore be detected without fetching any content.

Dmitri lists the store in the basic view, saves each memory's `id` together with its `content_sha256`, and compares the hashes on the next run. Only memories with a different hash need their text fetched. The basic view also lets him set `limit` up to 100, whereas `view=full` holds a page to at most 20 items.